**Worked example: reading two single sign-on records for one domain**

Suppose an administrator reviews two activities about example.com from the Claude Compliance API feed, `GET /v1/compliance/activities`. Both are trimmed here, with `actor` and the other shared fields left out.

```json
{
  "type": "org_domain_sso_routing_updated",
  "domain": "example.com",
  "previous_idp_connection_ids": [],
  "idp_connection_ids": ["idpc_01Ab..."]
}
```

The `domain` string names the verified domain whose single sign-on (SSO) routing changed. An empty `previous_idp_connection_ids` says that it routed to no identity provider connection beforehand, while `idp_connection_ids` shows one connection afterward. Had there been several, they would be listed in the order they were added to the domain. Both arrays are optional.

```json
{
  "type": "org_domain_sso_enforcement_updated",
  "domain": "example.com",
  "previous_claudeai_sso_enforced": false,
  "claudeai_sso_enforced": true,
  "previous_console_sso_enforced": false,
  "console_sso_enforced": false,
  "idp_connection_ids": ["idpc_01Ab..."]
}
```

The four booleans read as two pairs. For claude.ai, `previous_claudeai_sso_enforced` is `false` and `claudeai_sso_enforced` is `true`, so SSO went from not required to required. For the Console, `previous_console_sso_enforced` and `console_sso_enforced` are both `false`, so SSO was not required there before and still is not.

The field name `idp_connection_ids` appears in both records with slightly different meanings. In the routing activity it is the "after" half of a comparison. In the enforcement activity it is an optional snapshot of the connections that the domain routes to at the time of the change, again in the order added and empty if there are none. The enforcement schema has no matching `previous_idp_connection_ids`.